**Q: Can I see a history of what my agent changed in its memory, including deletions?**

Yes. Memory stores in Claude Managed Agents (public beta, header `agent-memory-2026-07-22`) record history for you. A memory is one text file in a store, and every mutation to it produces a memory version: an immutable snapshot with an ID prefixed `memver_...`, scoped to that memory.

Each version carries an `operation` value of `created`, `modified` or `deleted`, so a deletion is recorded just as an edit is. If the agent writes a note, revises it twice and then removes it, those four mutations produce four versions. Together the versions give you an audit trail, plus point-in-time rollback and redaction.